Ingrid wants to unit-test her removal tool without destroying anything real, so she is writing a fake server that imitates a successful reply. She had guessed that the body would be empty.

The Claude Compliance API's Delete Code Artifact endpoint, `DELETE /v1/compliance/apps/code/artifacts/{artifact_id}`, returns a JSON object on success. An example 200 body looks like this:

```json
{
  "code_artifact_id": "cart_xyz789",
  "id": "cart_xyz789",
  "type": "code_artifact_deleted"
}
```

Her fixture can use that shape directly. `code_artifact_id` identifies the deleted Code Artifact, `type` is a constant that confirms deletion, and `id` is a deprecated field that always repeats the value of `code_artifact_id`. A mock suits this endpoint because real deletions are permanent. Ingrid's assertions should treat the 200 as "deletion initiated and Artifact claimed", since content removal completes asynchronously.